**Q: Hi! Our Owner says she added a custom connector for the company in Claude, but I have no idea where it went. Where do I look, and do I have to do anything?**

Go to your list of connectors at claude.ai/customize/connectors/yours. On Team and Enterprise plans, a custom connector (a remote Model Context Protocol, or MCP, server added by its URL) appears in members' lists once it has been added in organization settings, and it's labeled as custom. Find that entry. If it shows **Connect**, click the button, and sign in if the server asks you to. Each member does this step individually and connects with their own account.